**The kind on my preserved-thinking diagnosis reads `multiple`. Where does the API list the rest?**

It doesn't list them. When several edits to already-sent content break preserved thinking on one request (on a Claude API model that has the feature, such as Claude Fable 5.2), the API reports only the earliest edit. The diagnosis header names the cause for the first failing `thinking` block, and the kind `multiple` tells you that more edits exist.

To get the complete list, run `prefix_diff.py` on the first-break pair, the two requests where that conversation first broke. It prints a line for each edit, such as `messages[0] (user) content[0] (text) changed`, including the ones that the header left out.